**Worked example: which Claude API configurations are dominated?**

The Claude Cookbook notebook "Cost Optimization on the Claude API" (August 9, 2026) ran a claims-adjudication agent through a ten-claim eval, with two trials for each cached configuration. Four of its rows, for the Haiku, Sonnet and Opus models that the notebook uses, were these:

| Configuration | Passes | $ per 10k tasks |
|---|---|---|
| `haiku · cached` | 7, 4 | 200, 189 |
| `sonnet · medium · cached` | 10, 10 | 500, 494 |
| `sonnet · low · cached` | 9, 8 | 484, 519 |
| `opus · low · cached` | 10, 10 | 1,206, 1,205 |

The Pareto frontier is the best mean pass count obtainable at or below a given cost per 10k tasks. To find it, average each row, sort by cost, and keep a row only if it raises the best mean seen so far.

Haiku is cheapest, at $194.50 with a mean of 5.5, so it starts the frontier. Sonnet at medium effort follows at $497 with a mean of 10 and lifts the frontier to the ceiling. Sonnet at low effort averages $501.50 and 8.5 passes, which is costlier and worse, so it is dominated. Opus at low effort ties on quality at more than twice the price and is dominated too. Sonnet with medium effort and prompt caching is the notebook's Pareto-optimal pick from this sweep.

The same test applies to an added feature. The notebook puts the code execution tool into the request's tools list with this definition:

```python
code_exec = {"type": "code_execution_20260120", "name": "code_execution"}
```

On top of the Sonnet medium configuration, that variant passed 10/10 twice at $589 and $581. Its $585 average buys no extra passes over the $497 point, so it lands in the dominated region for this eval.